**Questions and answers on Marketing Brain - SaaS, eCommerce & Sales**

*What is it, and where is it found?*
It is a plugin offering marketing expertise for SaaS (software as a service), eCommerce and sales. The Claude marketplace on claude.com carries its listing.

*Which company publishes it?*
Poptin is the publisher.

*Who are the people named in the listing?*
Tomer Aharon and Gal Dubinski are named. Their public work is the inspiration for the two founder perspectives that the plugin gives its users.

*Does a user hear from Aharon or Dubinski directly?*
No. The two perspectives are AI-simulated, and Poptin states that the founders don't participate.

*Which subjects can be explored with it?*
Poptin lists twelve, in this order: SEO, content strategy, social media, growth hacks, positioning, lead generation, email automation, ecommerce CRO, SaaS onboarding, retention, live chat and sales proposals. SEO stands for search engine optimization, and CRO stands for conversion rate optimization.

*How do those subjects relate to the plugin's name?*
Each field in the name appears in at least one topic: SaaS in SaaS onboarding, eCommerce in ecommerce CRO, and sales in sales proposals. The other nine topics, such as positioning, retention and live chat, are listed without any of those three labels.